Whether an organization can read a plugin marketplace over the Claude API depends on what kind of organization it is. A Claude Platform (Claude Console) organization has no access. Neither does an organization with HIPAA readiness enabled. Access belongs to Claude Enterprise organizations alone, and this rule applies to the whole beta Plugins API, including its Get Plugin Marketplace endpoint at `GET /v1/organizations/plugin_marketplaces/{marketplace_id}`.